**I've been reading the agent's own messages to guess whether a grading round is over. Surely Claude Managed Agents has a proper signal for this?**

It does: `span.outcome_evaluation_end`. Claude Managed Agents (beta) emits it when the grader, the separate context that scores work against your outcome's rubric, finishes one iteration. Its payload includes:

- `outcome_evaluation_start_id`, linking back to the start event
- `outcome_id`
- `iteration`
- `result`
- `explanation`
- `usage`

Branch on `result`, since it determines what happens next. The event marks the end of one grading round and not necessarily the end of the outcome: `needs_revision` sends the agent into another iteration. Also check `outcome_evaluation_start_id` before looking anything up with it, because it is an empty string when an interrupt arrived before evaluation started.